Long sessions in a genealogy research assistant break at the same point, just after a user taps "dig deeper". The developer pulls the response and finds a Claude API 400 `invalid_request_error` of this shape:

```text
messages.{i}: output_config.effort '{level}' differs from the '{current}' in effect before it; effort cannot change when thinking is disabled on this model. Use effort '{current}', or enable thinking.
```

The button inserts a per-message effort change, meaning a message that sets a different effort level than the one in force until then. The request also has thinking off, and this model refuses the combination. In the wording, "thinking is disabled" covers both `"disabled"` and the `"between_tools"` value of Claude Sonnet 5.5.

One fix is to delete the effort change at the position shown in `messages.{i}`. The other is to switch the request to adaptive thinking:

```json
"thinking": {"type": "adaptive"}
```